**Where do I cap spending for one Slack channel in Claude Tag?**

*I set our org-wide cap yesterday. Is there a different admin screen for capping a single channel?*

It's the same screen. Claude Tag's per-channel limits are on the usage page at `claude.ai/admin-settings/usage/claude-tag`, where you also set the organization's monthly spend limit. That page holds the per-channel spend breakdown too, so you can check what a channel has spent before choosing its limit. Channel work is capped by the organization's spend limit plus any limit on that channel.

Some admins never reach the page. A trial organization without usage billing enabled, a single-seat Team plan, an admin whose role can't view billing, and an organization with a hybrid desktop deployment are redirected to personal settings. Organizations billed through a reseller don't have the page.